Whether a sandboxed command may write to a path that appears in no filesystem list is configurable in Anthropic Sandbox Runtime (srt), whereas reading such a path is permitted under both choices. Making unlisted paths writable, which macOS and Linux support, switches off the mandatory deny paths and leaves `denyRead` and `denyWrite` in force. The embedder's own settings, the folder of a socket whose server executes what it receives, and anything else that must not change need an explicit entry. The key is `filesystem.default`, set to `"allow"` or `"deny"`, and when absent it follows the top-level `default`.